A 10 percent increase on token charges is the price of US-only inference with Claude: tokens are billed at 1.1 times the standard rates. Anthropic calls this the data residency multiplier, and the figure is identical for the Messages API and for Claude Managed Agents. In Managed Agents it is tied to the agent's configuration, taking effect when `model.inference_geo` is pinned to `"us"` and covering the tokens of sessions running that agent. Amazon Bedrock sessions are billed by AWS and fall outside these rates.